**Q: Checking my notes on our Mac fleet: in a managed preferences profile for Claude Code 2.1.345, the cleanup period keys have to go outside `Settings` or they're ignored. Have I got that right?**

You have. Claude Code 2.1.345 changed how it reads macOS managed preferences profiles, and two keys are affected: `cleanupPeriodDays` and `desktopSessionCleanupPeriodDays`. When either sits under `Settings`, it is ignored again, which is how things worked before 2.1.341. If your profile has them nested under `Settings`, move them and set them outside `Settings`.